Tired of editing access settings whenever a new service appears, the platform engineer at a brewery proposes one catch-all entry for the batch-notes assistant and everything else that SPIRE identifies:

```json
"match": { "subject_prefix": "spiffe://prod.example.com/*" }
```

This is the `match` block of a federation rule, the Workload Identity Federation resource that decides which identity tokens Anthropic exchanges for Claude API access. It is too wide on two counts. The prefix matches each workload in the `prod.example.com` trust domain, whether or not it has any reason to call Claude. And with no `audience` matcher, the rule accepts a JWT-SVID (SPIRE's signed identity token) issued for any audience, including one that a workload requested for an unrelated relying party.

A tighter block names the workload and the audience:

```json
"match": {
  "subject_prefix": "spiffe://prod.example.com/ns/brewing/sa/batch-notes",
  "audience": "https://api.anthropic.com"
}
```